Paying for more model capability than a piece of work needs is the cost problem that task-based routing is meant to avoid. The approach matches a request to models that satisfy the task's performance requirements at the right cost. In the Claude Marketplace, this is described as "Route by task," one of the capabilities that the listing for Ramp Router claims for that product.